**Q: Writing a test that should see the very first failure from the Claude API. As far as I know, the Python SDK doesn't retry unless asked, so the default client is fine?**

The default client will retry. In the Anthropic Python SDK (`anthropic`), the `max_retries` setting defaults to 2, so a retryable failure such as a 429 is attempted again before your test sees it. Setting `max_retries=0` turns automatic retries off entirely. You can set it on the client or for a single call through `with_options()`:

```python
import anthropic

# Every call from this client
client = anthropic.Anthropic(max_retries=0)

# One call only
client = anthropic.Anthropic()
client.with_options(max_retries=0).messages.create(
    model="claude-opus-5-6",
    max_tokens=1024,
    messages=[{"role": "user", "content": "Hello"}],
)
```

The same two places accept a higher number, such as 5, when you want more retries.